**Default model on a custom role**

Default model is an optional setting on the Models tab of a Claude Enterprise custom role. It selects the model that new conversations start on for that role. Only models the role has access to can be chosen, so a model turned off for the role under Model access isn't selectable. If model settings aren't configured, a new role starts on the organization default model. Admins find the tab under Organization settings > Roles.